**Q: What will I actually see after feeding a batch of documents to the claude-for-legal internal-investigation skill?**

A short report. The skill, in Anthropic's employment-legal plugin, tells Claude to state how many documents were reviewed, how many were surfaced as potentially significant, how many were logged as nothing significant, and how many new evidentiary gaps (missing documents or sources) were identified. Each surfaced item follows with a one-line description and the pull criterion, or surfacing test, that triggered it. The template reads:

```
Document review complete.
Reviewed: [N] documents
Surfaced: [N] as potentially significant
Logged as reviewed / nothing significant: [N]
New evidentiary gaps identified: [N]

Surfaced items:
[list with one-line description and which pull criterion triggered]
```